**Q: Am I right that the fixture files in commerce-agents' telecom `data/` folder split between the storefront and the portal?**

A: Yes. In the telecom example of Anthropic's anthropics/commerce-agents repository, `catalog.json`, `users.json`, `orders.json`, `policies.json` and `memory-seed.json` feed the storefront. The merchant portal is fed by `merchant_metrics.json` (daily base motion), `merchant_subscribers.json` (weekly series per plan, rate card, cohorts), `merchant_inventory.json` (device stock), `merchant_campaigns.json` and `merchant_messages.json`. Sessions and identity are not part of these fixtures. They come from the shared host code in `demo_common/`, where a session id stands for either a demo profile or the one merchant.